**`bearerTokenType` and `scopes` in `inferenceIdpOidc`**

`bearerTokenType` and `scopes` are fields of `inferenceIdpOidc`, the OpenID Connect (OIDC) settings for identity provider sign-in to Amazon Bedrock in Claude Desktop on 3P (2.7032.0 or later). Set them when the proxy in front of Bedrock validates OAuth access tokens. By default the proxy receives the OIDC ID token, and it must check that the token's `aud` equals the organization's `clientId`.